**EFS customer-held bucket setup: the division of work**

The customer-held bucket setup in Enterprise Frontier Safeguards (EFS) on Claude Platform splits the work between your organization and your customer. Your organization registers the bucket. The customer creates it, in Amazon S3 or Google Cloud Storage, and also creates any key that the setup uses. When those parts are done, your organization links a workspace with EFS to that customer.